**Q: How do I set up the environment for the content moderation example in Anthropic's claude-cookbooks repo?**

The content policy enforcement cookbook lives in `capabilities/content_moderation` of the claude-cookbooks GitHub repository, and its dependencies can be installed in either of two ways. If you have the whole repository checked out, run this from the repo root:

```bash
uv sync --all-extras
```

For a standalone setup, install the two packages directly:

```bash
pip install anthropic python-dotenv
```

The location matters for the first command, because the `uv` step is meant to run at the top level of the repository rather than inside the cookbook's own folder.